**Q: If I run several copies of the reconciliation scheduler from the Zoom plugin's distributed meeting architecture, what stops them all from reconciling at once?**

A distributed lock does. In "Distributed Meeting Creation and Event Processing with Fallbacks", a reference in `partner-built/zoom-plugin` of the GitHub repository anthropics/knowledge-work-plugins, the example scheduler `reconcileLaggingMeetings` elects a leader by wrapping its work in `withLock` on the key `'zoom:reconcile:leader'`. Reconciliation here means repairing stored meeting state that has fallen behind. Only the instance that acquires the lock runs it, and the others return without doing anything.

```ts
await withLock(deps.lock, 'zoom:reconcile:leader', async () => {
  const lagging = await deps.stateStore.listLagging(5 * 60_000, 250);
  for (const item of lagging) {
    await deps.reconcile(item.meetingId, item.hostUserId);
  }
});
```

The `withLock` helper works like this:

```ts
const got = await lock.acquire(key, 10_000);
if (!got) return;
try {
  await fn();
} finally {
  await lock.release(key);
}
```